**Q: I've always put static instructions in the system prompt for caching. I'm about to publish a Claude Code mod for other people, so I should do the same with `$.model.complete`, right?**

Not for a published mod. Put the static content that your `$.model.complete` calls share at the start of `prompt`, the field that becomes the user message, and set the cache breakpoint there.

`system` is an equally good place only when you know that the requests go directly to the Claude API, with an API key or a Claude subscription. In that setup either field works. A mod that other people run can't count on it, because you don't choose their provider, and through a cloud provider or an LLM gateway a breakpoint in `system` can miss the cache. Absent that certainty, `prompt` is the default.